Two weeks was the time one enterprise customer needed for a project that its CTO had estimated at four to eight months under traditional development. The longer figure is the CTO's estimate, and the result concerns a single customer. It was documented by Augment Code, a company that uses Claude through Vertex AI on Google Cloud, and it appears in Anthropic's article on transitioning to agentic coding as an example of accelerated development timelines.